Trying the Claude API before an enterprise commitment starts with a conversation rather than a sign-up button. Anthropic provides no self-serve trial and no free tier for the API, so an enterprise evaluator goes to claude.com/contact-sales and asks the sales team about a trial. Outside enterprise evaluations, developers get started by buying credits in the Claude Console or by claiming the monthly API credits of a Claude Max, Ultra, or Team plan.